**The trigger in "Reminding a quiet agent to send progress updates"**

In "Reminding a quiet agent to send progress updates," one of Anthropic's thinking examples for Claude Platform, the reminder is set off by a count. What gets counted is silent tool-calling steps, the steps in which the Claude agent called tools and said nothing. The application tracks that number and uses it to decide when to send a turn-scoped system message, a system message scoped to a turn, asking Claude for an update.